# Briefing: Anthropic's On-Call Kit and Its Fictional Incident Threads

**What the kit is.** The On-Call Kit, published in the GitHub repository `anthropics/oncall-kit`, puts Claude in a team's incident channel. When an alert fires, Claude investigates and posts a first-pass diagnosis with a link behind every claim. A human decides what to do. Claude then watches the fix land and writes down what was learned. The kit accompanies Anthropic's blog post on building a CI on-call with Claude.

**Its status.** The README carries this notice: "Reference implementation. Not maintained and not accepting contributions."

**How it is organized.** The repository holds playbooks, templates and a guided setup that drafts the playbooks from a team's own incident history. Its skills are markdown instruction files, each telling Claude how to do one job, such as triaging an alert or writing a handoff. Skills name capabilities, such as the metrics source, the log store, the pager and the code host, rather than vendors. A generated file, `STACK.md`, maps each capability to the tool that the channel has connected.

**The incident threads in the repository are invented.** Under `test-fixtures/corpus/threads/` sits a test-fixture corpus of incident threads. The file `INC-2032.md` is one example, and its title marks it "FICTIONAL — test fixture". It describes an `mq-stall` alert dated 2026-06-29 that a responder called Priya Shah traces to a stale lease left after a coordinator deploy, and that she fixes by clearing the lease. The incident, the person and every detail in that thread are sample data. They do not describe a real outage or a real engineer.